What goes into a grading model and what comes out of it both need control in a Claude API eval. On the way in, the response being graded is untrusted data, so any instructions inside it carry no authority, and the criteria are specific properties that can be checked. On the way out, structured output lets the verdict be parsed deterministically. These practices make up the concrete-rubric rule, which replaces a bare "which is better?" prompt.